Three months in, the program manager at an engineering consultancy can't name a single win from the company's AI deployment. Her instinct is to redesign the value survey or conclude that the tool doesn't suit engineers.

The product is Claude Cowork, which takes delegated multi-step tasks and returns deliverables. Its success metrics fall into three columns, left to right: are people using it, how deeply, and is it paying off? When a column underperforms, look left first, because low value almost always traces back to an adoption or engagement problem upstream.

She should start with usage measures such as activation rate (logged in divided by licensed), weekly actives by cohort and week-2 retention. Next come depth measures such as sessions per active user and uptake of connectors, skills and plugins. If few engineers have delegated a real task, that gap needs fixing before value can show up.